When a data team no longer wants a query treated as officially approved in Claude Data, withdrawing the approval has a visible effect: the certified badge disappears from dashboards built on that query. The withdrawal takes two actions, switching off the "Certify query" setting and then clicking "Save." This is how certification is removed in certified queries, which is a beta feature.